The team behind a hotel concierge chatbot hasn't decided whether conversation logs belong in its S3 bucket, and has penciled in a second infrastructure project for when it does. That project isn't needed. Every bucket setup for Enterprise Frontier Safeguards (EFS) on Claude Platform creates all seven IAM roles, used or not, so a later choice of what the bucket keeps calls for no update to the setup.

One of the seven is the transcripts role. Through it Anthropic writes transcripts under `transcripts/`, and lists and permanently deletes them there, but it cannot read one. Anthropic names each session's job in a source identity, which CloudTrail records. The transcripts role accepts three: `anthropic-efs-transcripts`, `anthropic-efs-transcripts-removal` and `anthropic-efs-transcripts-check`.